While reading old pull requests for a conference talk on the Model Context Protocol (MCP), Farah notices something odd. The protocol was adopting JSON Schema 2020-12 for tool schemas, yet the protocol's own schema pointed to an older version. She suspects she has misread it.

She read it correctly. At the time of SEP-1613, the MCP proposal created on 2025-10-06, the schema for the MCP specification itself referenced `draft-07`. It was generated with the `typescript-json-schema` package, which only supported draft-07. SEP-1613 raised this as an open question.

The 2020-12 default covers schemas embedded in MCP messages, such as `inputSchema`, `outputSchema` and `requestedSchema`; the specification's own schema was raised separately. Farah's slide should date the mismatch to the proposal, because SEP-1613 does not reflect protocol changes made after finalization.